**Our CI bot fixes lint errors and nobody is watching a terminal. I assume that rules out the `claude_code` preset in the Claude Agent SDK?**

That assumption doesn't hold here. Unattended coding automation, such as a CI job that fixes lint errors or reviews diffs, still fits the `claude_code` preset, because the work itself is what the preset is written for. The preset is the Claude Code CLI's system prompt, and most of it is coding guidance.

The surfaces that do call for a custom prompt are chat UIs, structured-output consumers and non-coding automation. For your lint job in TypeScript, set the preset explicitly, since the SDK's default is only a minimal prompt:

```typescript
systemPrompt: { type: "preset", preset: "claude_code" }
```